Learning a PostgreSQL table's column names, data types, nullability and default values takes a single query, once the actual table name is substituted for the placeholder `'my_table'`.

```sql
SELECT column_name, data_type, is_nullable, column_default
FROM information_schema.columns
WHERE table_name = 'my_table'
ORDER BY ordinal_position;
```

Rows come back ordered by `ordinal_position`. This is the column details pattern from `/explore-data`, the profiling skill in the Data Analyst plugin that Anthropic publishes in its knowledge-work-plugins repository, and it assumes a warehouse connection.